Late on the last day of close, a junior accountant at a restaurant group is left with a tiny gap between the ledger and the bank that he cannot explain. He is tempted to ignore it because it is so small. The example escalation table in the reconciliation skill of Anthropic's finance plugin sets no minimum for this case. An unreconciled difference of any amount is marked "Cannot close — must resolve or document". He therefore has two options: find the cause and resolve it, or document the difference. Like the rest of that table, the entry is illustrative, and the skill tells organizations to set thresholds from their own materiality level and risk appetite. It gives no financial advice, and qualified financial professionals should review reconciliations before sign-off.